**Blocking the same connector twice: error or overwrite?**

*My script runs nightly and calls Set Connector Request Block for every connector on our deny list. Will the second run fail on connectors that are already blocked?*

An existing block causes neither an error nor an overwrite. A Connector Request Block is the record that stops an organization's members from asking for one directory connector. If one is already present, calling `POST /v1/organizations/connector_request_blocks/{directory_connector_id}` again leaves the existing block as it is and returns it. Your script doesn't need to check for a block first. Keep in mind that the endpoint returns `404` for a connector that the connector directory doesn't list and show to your organization. It is part of the Claude API's beta Connectors API, for Claude Enterprise organizations only.